A registry that records every Claude Managed Agents memory store needs three webhook subscriptions: one for new stores, one for archival (`memory_store.archived`) and one for deletion (`memory_store.deleted`). It should also expect new entries that match no request from your application, because a process operated by Anthropic can clone one of your stores. Such clones and the stores that you create arrive under the same type, `memory_store.created`.